The Cyber Verification Program is an Anthropic access program that can be combined with Enterprise Frontier Safeguards (EFS), in beta on Claude Platform. Compatibility isn't universal, though: some Anthropic access programs can't be used together with EFS. For that reason, a company that wants EFS should report which programs its organizations use, either to its Anthropic account team or to Anthropic support.